Some of Anthropic's servers can pick up a workspace's new storage setting later than others, so the first objects in your bucket don't mean every server has the change. With customer-owned storage in the Enterprise Frontier Safeguards (EFS) beta, confirm that new objects arrive, let 10 more minutes pass, and stick to test requests throughout. Sealed Safety Data sent sooner might end up in Anthropic-managed storage. The signal fails when a different workspace is already sending data to the same bucket, and in that case your Anthropic account team is who to ask before sending real traffic.